**We treat `claude_plugin_security_scan_completed` as "scan passed" and use its `plugin_version` to look up the version in the Claude Enterprise Plugins API. The lookups fail. Why?**

Both assumptions need fixing. This Compliance API Activity Feed event fires whenever a plugin content scan ends with `status: completed`, regardless of its `assessment`, so it tells you the scan finished and not that the result was favorable. A scan that ends `errored` produces no event at all, so do not wait on the feed for one.

The lookups fail because `plugin_version` in this event is not a version ID. No field on a plugin version corresponds to it either, so it cannot serve as a join key to the version object.